Svetlana maintains a dashboard of her company's Claude projects. Her incremental job uses generously overlapping time windows, yet a colleague points out a project dated months ago that the dashboard has never shown.

On the Compliance API's List projects endpoint, `GET /v1/compliance/apps/projects`, a project can join the list carrying earlier timestamps. A request restricted to a recent period through the `created_at` or `updated_at` time filters will leave such a project out, because its dates fall before the window. To list those projects too, the time filters must be omitted.

She adds a second job that calls the endpoint with no `created_at` or `updated_at` parameters, pages through the full result, and merges it into the dashboard's table by project `id`. The filtered job keeps handling newly created projects between those full passes.